A software developer who volunteers for a gliding association has been asked to review a flight planning plugin before members add it to Claude. She wants the exact list of tools it exposes so she can note them in the association's guide. The Claude marketplace listing for Airfield Directory, a plugin with airfield reports, fees and aviation data for general aviation pilots, shows six tools:

```
taxonomy_list
airfield_search
airfield_list_by_h3
airfield_get
airfield_weather_get
airfield_webcam_image
```

Five of the six names begin with `airfield_`, and `taxonomy_list` is the only exception. Alongside the tool names, the Airfield Directory listing describes the plugin's features, which include searching more than 40,000 airfields, geo searches, live METAR/TAF weather and live airfield webcams.